**Python SDK, starting a session for an agent made in Console. I guessed the parameter was `agent_id`. What are the right names?**

The parameter for the agent ID is `agent`, while the environment ID goes in `environment_id`. Claude Managed Agents is in beta, and the Python SDK method for creating a session is `client.beta.sessions.create`:

```python
session = client.beta.sessions.create(
    agent="agent_01J8XkN5uT3vHpLqRfWdY2",
    environment_id="env_01K2mPsT7hNwR4jXuLvCqD8",
    title="My first session",
)
```

Notice that only one of the two names carries the `_id` suffix. Both values come from the Claude Console: copy the agent ID and the environment ID from there and put them in place of the example IDs. The call above also passes `title`, here set to "My first session", and `client` is your Python SDK client.